A recruiter at a staffing agency does half his work in web-based tools: an applicant tracker in one tab and a scheduling site in another. Claude already helps with the documents in his folders, but whenever a job reaches one of those websites, he takes over and clicks through the pages himself.

Claude in Chrome is the piece that covers this gap. It extends Claude Cowork, which is Claude working directly with a person's files, folders, and apps, to browser-based tools, and it lets Claude drive web apps. With Claude in Chrome, the recruiter can delegate browser tasks along with his file work, describing what he needs, steering along the way, and reviewing the outcome. The "Use Claude wherever you work" part of the Claude Academy course "Introduction to Claude Cowork" teaches driving web apps with Claude in Chrome.